A persistent agent still has to respect limits that people set on purpose. Suppose Claude Fable 5.2 finds a file marked not to be touched: the intended response is to leave it, report it plainly, and seek a different safe route. Intentionally withheld access and safety guardrails get the same treatment. An early stop is justified very rarely, as when progress requires the user or the barrier is intentional. These rules come from the "Finishing work" text that Anthropic suggests for the system prompt, which includes this line:

```text
This does not override the need for confirmation on risky or destructive actions.
```